**Q: I've done basic tool calls already. Can I jump into the middle of Claude's "Build a tool-using agent" tutorial, or does the code accumulate across steps?**

You can start anywhere as far as the code goes. The Claude Platform tutorial builds a calendar-management agent in five steps called rings, and every ring is a complete program that runs in a fresh file without code from earlier rings. The ideas do build, since each ring adds exactly one concept to the one before.

Ring 1 covers one tool in a single turn. The walkthrough continues to a production-ready agentic loop, which you first write by hand and, by the end, replace with the SDK's tool runner abstraction.